Masnet, the Claude marketplace plugin for Chile's public procurement, can act as well as read, provided the user authorizes it. It can leave notes, reminders and marks, and these can be undone for 24 hours. It can also prepare emails, decisions, bid lines and quotes, but it only prepares them: the user confirms those items in Masnet.